The finance lead at a veterinary advice service asks a pointed question: when `claude-fable-5-2` starts an answer, declines partway through and a backup model takes over, is the abandoned part free?

It is not. The service uses server-side refusal fallbacks on the Claude API, a beta feature in which the `fallbacks` request parameter has a declined request re-run on another model within the same call. Two charges apply in this case. The mid-stream decline is billed at normal rates. The rescue, meaning the fallback model's run, is billed at that fallback model's own rates, so a rescue by `claude-opus-4-8` is priced as `claude-opus-4-8`. Cache repricing is applied automatically, with nothing for the developer to configure.

The normal-rates rule describes declines that happen mid-stream. A decline before any output is a separate case, covered under "How refusals are billed" at https://platform.claude.com/docs/en/build-with-claude/refusals-and-fallback#how-refusals-are-billed.